Rashid maintains an internal dashboard for a hotel group and wants to add a panel on Claude API consumption. He has a plain HTTP client and needs to know the method, the address and the headers before he writes anything.

The Claude Usage & Cost Admin API is called with HTTP GET requests under the base URL `https://api.anthropic.com/v1/organizations`. Each request carries three headers: `anthropic-version: 2023-06-01`, `x-api-key` set to an Admin API key from the Claude Console (format `sk-ant-admin...`), and `Content-Type: application/json`. Options travel as query parameters. In Python with `requests`:

```python
import os
import requests

base_url = "https://api.anthropic.com/v1/organizations"
headers = {
    "anthropic-version": "2023-06-01",
    "x-api-key": os.getenv("ANTHROPIC_ADMIN_API_KEY"),
    "Content-Type": "application/json",
}

def make_request(endpoint, params):
    response = requests.get(
        f"{base_url}/{endpoint}", headers=headers, params=params, timeout=30
    )
    response.raise_for_status()
    return response.json()
```

For token data, Rashid passes `usage_report/messages` as the endpoint.